**Paths to delete by hand after an older Claude Code purge fails**

Four directories can call for manual cleanup in Claude Code: `~/.claude/projects/`, `~/.claude/tasks/`, `~/.claude/debug/`, and `~/.claude/file-history/`. Paths inside them must be removed by hand when they appear in a `Couldn't delete` list printed by a version earlier than v2.1.339. That list comes from a failed `claude purge`, the command that clears a project's local state. The manual step is in addition to the usual recovery, which is to fix the cause or follow the instructions for each item and then repeat the command.